**MCP tunnels on Claude Platform: where does the `setup` thing come from? Separate image?**

It ships inside the `mcp-proxy` image as a binary named `setup`, and its canonical name is the setup component. With programmatic access, the mode in which credentials are provisioned through Workload Identity Federation, it runs alongside the proxy and cloudflared containers and provisions the credentials they need. The same binary provides the `renew-cert` command.

Its label depends on how you deploy. In Helm it is the setup Job, which runs as a pre-install hook. In Compose it is the `setup` service, tied to a Compose profile. "Setup hook", "setup binary" and "setup CLI" also refer to it. MCP tunnels are currently in research preview.